**`credential_host_restricted`: which domain entries count**

`credential_host_restricted` (`400`) on a credential request means that a domain entry blocks, or holds for approval, one of the credential's hosts or its token endpoint. In the Claude Tag API (beta, Claude Enterprise only), the entry can sit in any Bundle of the organization, including one attached somewhere else, and it counts even if it blocks only some methods or paths. The message calls the entry a network rule:

```text
{allowed_hosts or auth.token_endpoint}: a network rule of the organization blocks requests to a host, or holds them for approval
```